**Reading `"stop_reason": "pause_turn"`**

`"stop_reason": "pause_turn"` on a Claude Messages API response reports that Claude was running server tools and the server-side sampling loop reached its iteration limit. Server tools, such as web search, are tools that the API runs rather than the developer's code. By default, the loop is capped at 10 iterations for each request. The turn is paused rather than complete, and the application sends the assistant content back in a new request so that Claude can carry on.